An Admin API key can't be used to set up a `wag` credential, the vault entry behind workload authorization grants in Claude Managed Agents (a Claude API beta, available by request). Three authentication methods work: a Developer API key, Workload Identity Federation, and CLI sign-in. The caller also needs permission to create vaults and credentials where the agents run. Outside the Default Workspace, that comes from the Workspace Developer role; inside it, from the `developer` organization role.